"Study Participation Data" is Anthropic's collective term for the information it collects when a person takes part in Anthropic Interviewer, the research survey tool on Claude Free, Pro and Max. For sessions completed on or after March 23, 2026, the term covers four kinds of information: the responses provided during the interview, any associated survey or study metadata, associated account data, and metadata about the person's participation, such as timestamps and session identifiers.